**Q: I expected Claude's Chrome side panel to ask before every click, but it just kept going. And if I change that, will I have to redo it each time?**

The Claude in Chrome side panel starts in a mode called "Automatically approve." In this mode Claude works continuously, reviews each action for safety, and pauses to ask you when something needs your approval, which is why you weren't prompted at every step.

You won't need to repeat the change. Once you switch to a different mode, the side panel keeps your choice for future sessions. Keep in mind that the extension acts directly on websites for you and is still risky, even with Anthropic's safety classifiers.